A legal question that starts in one practice area can call for work in another, and three plugins in Anthropic's claude-for-legal repository are built to pass such questions along openly. Whenever one of them finds that a sibling plugin is needed, it raises a flag and spells out the question to answer in that plugin. The three are product counsel, privacy and, as the third leg, AI governance (`ai-governance-legal`). The AI Governance plugin's README calls this arrangement the "plugin triangle".